**Our client pins an agent version. Does it matter after a risk detection fix?**

*We run self-hosted Claude Managed Agents, with a coordinator and a backend client that both pin a specific version of the agent that got flagged. I assumed fixing the agent was enough.*

It matters, and the agent fix alone isn't enough. Any coordinator or client that pins the agent's old version has to be updated as well once you've applied the fix. Do this alongside the session cleanup: interrupt running sessions, then update each session's tools or archive it. Keep in mind that an archive can't be undone and may cost the session its files.